Kwame, a systems administrator at a publishing house, has long granted staff only the accounts and folders their jobs require. Now an AI agent has been given several tools, and he senses that controlling what it can reach leaves out what it does once it gets there.

The idea he is missing is least agency, a new term coined by OWASP and presented in Anthropic's guide "Zero Trust for AI Agents". It extends least privilege to agentic applications. Least privilege, the practice Kwame already follows, constrains what users and systems can access. Least agency goes further by restricting three things about each agent tool: what it can do, how often, and where. Kwame can apply it by going through the agent's tools one at a time and setting a limit on each of those three points.